Google Search Console by PaidSync.ai is a plugin listed in the Claude marketplace. Its listing describes it as a set of Google Search Console skills meant for two audiences: site owners and SEOs, the people who work on how a site appears in search results. The name identifies both the data it deals with, Google Search Console, and the company behind it, PaidSync.ai.